`revision.dirty` is a field in `scan-meta.json`, in a scan's run directory, that the Claude Security plugin's report spec tells the Security Lead agent to read when writing the report's opening paragraph. On `true`, the report says the repository's working tree held uncommitted changes or untracked files, but it never names or explains them, because which ones is not recorded. On `null`, it says the tree state could not be determined. For any other value, the report says nothing about it.